Under certain organization and workspace settings, the Claude API rejects requests from browsers although the credential is valid. Legacy zero data retention (Legacy ZDR) and HIPAA readiness are two such settings. Nothing in the Claude Console overrides the block, and replacing the key doesn't address the cause. Since the block covers only requests with an `Origin` header, a back end that creates its own new request normally avoids it. The rejection is a 401 `authentication_error`, recognizable by a message that begins `CORS requests are not allowed for this Organization`.